Amara added status updates to the server behind her clinic-scheduling app's slow reporting tool. She ran the app again and the screen looked the same as before, so she began hunting for a bug in the server code.

The missing piece may be on the other side. In the Model Context Protocol (MCP), the server emits logging and progress notifications, but the client application has to set up callback functions to handle them, and the client decides how users see them. With the Python MCP SDK, Amara writes one async function for log messages and passes it as `logging_callback` when creating the `ClientSession`. She writes another for progress and passes it as `progress_callback` to `session.call_tool()`. Whatever those functions print or draw is what her users get.